**Quick check: an MCP tool handler can send back readable text and a structured object in the same result, can't it?**

Yes, and the sample handler in Anthropic's mcp-builder Node/TypeScript guide, which covers v1 of `@modelcontextprotocol/sdk`, does so when its search finds results:

```typescript
return {
  content: [{ type: "text", text: textContent }],
  structuredContent: output // Modern pattern for structured data
};
```

The `content` array holds a text item whose value, `textContent`, is the formatted text representation of the results. The `structuredContent` field holds `output`, the object with the totals, the pagination fields and the list of users. The guide's comment describes `structuredContent` as the modern pattern for structured data.